An `error_code` of `skill_name_taken` signals a naming conflict between skills in the Plugins API, which is available to Claude Enterprise organizations only. The status is `409`. It occurs when the plugin is in the library marketplace and one of the plugin's skills has the same name as an organization skill. Read `error.details.skill_name` to learn which name is involved. There are two remedies: retry with an upload or a version that contains no skill of that name, or remove the organization skill in claude.ai.